Step 1 of the close-month skill, in Anthropic's small-business plugin, runs month-end-prep on the target month. Its outputs are the reconciliation table, the flagged items (uncategorized transactions, suspicious duplicates, missing receipts), the profit-and-loss (P&L) narrative, and the close packet as an XLSX plus a one-page PDF. The gate is month-end-prep's own Step 6 sign-off, which still holds: the owner triages every flagged item, or explicitly skips it, before anything downstream runs.